**Auto-resume helper names by SDK language**

Automatic resuming for Resumable Messages (beta, Claude API) goes by a different name in each Anthropic SDK:

- Python: `BetaAutoResumeMiddleware`
- TypeScript: `betaAutoResumeMiddleware()`
- Java: `BetaAutoResumeInterceptor`
- C#: `BetaAutoResumeHandler`
- Go: `betaresumption.WithResumes()`
- Rust: `beta_max_resumes()`

The helper is passed when the client is created, along with a limit on how many resuming requests each turn may use. The SDK then continues paused turns, so the application doesn't handle resumption tokens.